**Q: I ran `claude remote-control` in a freshly cloned repo and Claude Code asked whether I trust the directory. Will it remember my answer?**

In most directories, yes. The prompt is workspace trust. When you start Remote Control (the feature for continuing a local Claude Code session from claude.ai/code or the Claude mobile app) with `claude remote-control` somewhere you haven't trusted yet, the command first prints what trusting that directory turns on. It then asks this before starting:

```
Trust <directory>? [y/N]
```

Reply `y` and the choice is saved. Your home directory is the exception: a `y` given there isn't saved.